Seven parts, in a set order, make up the baseline minutes: header block, opening, attendees, approval of the prior meeting's minutes, a section for each agenda item, adjournment and signature block. The header carries the type of meeting or the committee, the company, the date and the place. At the end the secretary signs, with the chair countersigning in some formats. This outline, meant to be adapted to house format, comes from the board-minutes skill in the corporate-legal plugin of Anthropic's claude-for-legal repository.